Gambit Robotics uses Claude Code for engineering work that mostly involves complex, stateful logic, where keeping context straight across workstreams is the hardest part. The team runs multiple context windows for different tickets in parallel and reviews the output with custom checks and tooling. According to Anthropic's case study, Claude Code's plan mode has been especially useful for re-establishing context on returning to a task, which cut ramp-up time and made it easier to ship features and fix bugs.